**Items 1 to 3 of the `demand-draft` pre-draft gate**

The pre-draft gate is the checklist that the `demand-draft` skill (litigation-legal plugin, Anthropic's claude-for-legal repository) runs before drafting a demand letter. Its first three items build on the intake. Item 1, the privilege filter, lists the intake's privilege filters and asks for confirmation that none will appear in the draft. Item 2, admission risk, asks for a yes or no per item on whether the phrasing is controlled or removed. Item 3, accord-and-satisfaction, shows any flagged risk and asks whether the demand inadvertently satisfies or accepts a separate claim.